Session resources, mount paths and file upload make up the input side of the files feature in Claude Managed Agents. The output side lets a developer list a session's outputs and download them. For code kept on GitHub there is a dedicated resource, `github_repository`. It supports multi-repo mounting, which means mounting more than one repository, and it supports token rotation.